**Q: If I set `anthropic-beta` myself in the request headers with the Anthropic TypeScript SDK, my value takes precedence. Can you confirm?**

Confirmed. In the Anthropic TypeScript SDK (`@anthropic-ai/sdk`), `options.headers` is merged last, so an explicit `anthropic-beta` header from the caller wins.

A related detail concerns the `parse` method: it adds the beta value `structured-outputs-2025-12-15` itself. The CLAUDE.md of the anthropic-sdk-typescript repository records the two facts together, the merge order of `options.headers` and the value that `parse` supplies on its own.